**Reversibility ledger for Enterprise Frontier Safeguards**

Enterprise Frontier Safeguards (EFS) is in beta. Several changes that come with it outlast the setting that caused them, and some reach past the workspaces chosen for EFS. The table lists each change with its trigger, its scope and whether you can reverse it.

| Change | Trigger | Scope | Reversal |
| --- | --- | --- | --- |
| The Compliance API turns on and records activity | Accepting the EFS terms | Your organization and any other eligible organization linked to your Verification Portal profile | You can't turn it off yourself in a Claude Console organization that has EFS |
| Copies of API requests and responses may be kept | Getting access | Workspaces configured to retain data, in Anthropic-managed storage or your own bucket | Later settings changes leave existing copies in place |
| Access Transparency on Claude Platform on AWS | Turning on EFS, or attaching a customer-managed key | One workspace | None |
| Access Transparency on Claude Platform or Claude Models on Google Cloud (Anthropic managed) | Turning on EFS, attaching a customer-managed key, or turning off Anthropic Human Review | One workspace | None |

Access Transparency records Anthropic personnel access to the data it covers. A company that offers EFS to its customers follows different rules for it in the organization carrying that traffic.

The Compliance API row has two boundaries. An organization linked to the portal profile after acceptance can get the Compliance API too. A Claude Console organization doesn't pass it up to a parent organization or across to the parent's other organizations.

Acceptance also grants a capability: an Organization Admin becomes able to turn off Anthropic Human Review.